**Session tools after an agent's tools change**

A session's tools on a self-hosted Claude Managed Agents server are the ones that it started with, and editing the agent doesn't alter them. If you changed the tools of a paused agent, deal with its existing sessions before unpausing. One option is to update each session's tools while the agent's `status.type` is `paused`. The other is to archive the session.